# Questions about stalled or blocked work in Claude Code

**Why did Claude Code object to a `cat` command?**

If the message says the command `has nothing to read, so it could wait forever`, the `cat` call was given no input. Tell Claude either to drop the command or to supply something for it to read.

**What does `Script execution timed out after 30000ms without yielding` mean?**

This error comes from a workflow, which Claude Code runs from a script. Some part of that script ran for 30 seconds without awaiting anything. Have Claude fix that particular part of the script.

**I only denied Bash. Why is the Monitor tool refused too?**

Monitor runs code just as Bash does, so a permission rule that denies Bash can cover it. The refusal states this directly: `Permission to use Monitor has been denied: it runs code as Bash does, and a rule denies Bash.`

**A subagent reported `saved conversation has changed`. How do I get the task finished?**

A subagent is a separate agent to which Claude hands a task. When this message concerns one, you have two options. Claude can complete the task itself, or it can start a new subagent. If you choose the second option, specify that the new subagent must not be a fork, which is one particular kind of subagent.

**Do these answers depend on where I run Claude Code?**

They apply in the CLI, the Desktop app and cloud sessions, because all three wrap the same Claude Code CLI.